A front-end developer at a university is adding Previous and Next buttons to an admin screen that shows claude.ai chats. The screen has two views, one for a single staff member and one for everyone, and she wants Previous to work in both.

With the Compliance API's List chats endpoint, `GET /v1/compliance/apps/chats`, only one view can have it. Paging backwards means taking `first_id`, the cursor for the start of the current result set, and passing it as `before_id` on the next request. Backward pagination is supported only for per-user queries, where `user_ids[]` is set. Org-wide queries, which omit `user_ids[]`, do not accept `before_id`.

So she wires Previous to `before_id` in the single-person view and leaves it out of the everyone view, where the API moves forward by sending `last_id` as `after_id`.